**Our build tool's HTTP step strips directories from uploaded file names and I can't override that. How do we publish a plugin with it?**

Package the plugin as one `.zip` or `.plugin` archive and send that as the single `files[]` part. This is the route whenever a file's path cannot be set.

The reason lies in how `POST /v1/organizations/plugins` in the Plugins API (Claude Enterprise organizations only) reads individual files. Each multipart part's file name sets that file's path within the plugin, so the manifest has to arrive named `.claude-plugin/plugin.json`. A tool that strips directories sends it as plain `plugin.json`, and a manifest under its base name alone is not found. Per-file uploads work only when the client lets you put the full relative path in each part's file name.